A marketing team is reviving last year's spring campaign and wants its Claude project labeled with the old campaign name. The developer knows this label accepts free-form text, so a `400` on that one name is a surprise.

The label is a project tag, set with the Claude Admin API (beta, header `ce-project-tags-2026-10-09`). The response's `error.details.error_code` is `tag_value_archived`. It means the tag key takes any value, but this particular value is archived on the list that the key keeps. The fix is to use another value, so the team picks a new name for this year's campaign.

A similar-looking code, `tag_value_not_on_list`, belongs to the other kind of key, one that takes only values on its list. For `tag_value_archived` the key is open to any value, and the archived one is refused.